A tide-forecast hobby site has a shell job that asks Claude Opus 5.6 for a daily blurb, and today it fails. The developer starts installing a traffic-inspection proxy to watch what leaves the machine.

No extra software is needed. The `ant` CLI for Claude Platform has a global flag, `--debug`, that works with any command. It prints the exact HTTP request and the HTTP response to stderr, the standard error stream, and API keys in that printout are redacted.

```bash
ant --debug messages create \
  --model claude-opus-5-6 \
  --max-tokens 1024 \
  --message '{role: user, content: [{type: text, text: "Write a short blurb about spring tides."}]}'
```

Because the trace shows both directions, the developer can compare what was sent with what the Claude API answered and see which side holds the surprise.